`google-analytics-4` and `google-search-console` are two analysis skills in the Windsor.ai for Shopping Feeds plugin for Claude. The first analyzes Google Analytics 4 (GA4) data for a website or app, including sessions, users, new users, engagement and conversions/key events. The second analyzes a site's organic Google Search performance, including clicks, impressions, CTR (click-through rate) and average position.